An engineer who looks after a team's laptops is about to approve a one-line npm change that gets Claude Code working under npm 12. He wants to know how far the change reaches: does it cover one reinstall, or everything afterward?

The line adds the package to `allow-scripts` in the user npm config:

```bash
npm config set "allow-scripts=@anthropic-ai/claude-code" --location=user
```

Its effect persists. Once `@anthropic-ai/claude-code` is on the list, npm runs Claude Code's install scripts, including the postinstall step that places the binary, on every later install and update. The setting also reaches beyond the global install: npm runs those scripts in project installs whose `package.json` sets no `allowScripts`. Because the command replaces the whole value, anything that `npm config get allow-scripts` lists must be included inside the quotes.